A cell supervisor closes his notes on a scrapped part with "worn tool" and replaces the tool. He suspects the same scrap will turn up again next month, because nothing about how the cell runs has changed.

What he has recorded is a symptom. The root-cause-capa skill in the Claude for Manufacturing plugin tells Claude to keep pushing past a symptom until the answer is something a system-level change could prevent. The skill's reference draws the distinction by use: a symptom tells you who to talk to, while the root cause tells you what to change so the problem cannot happen again. For a worn tool, its example root cause is a tool-change interval set for a different material. That second kind of answer is what D7 (Prevent recurrence) of the 8D, the eight-discipline problem report, needs.